**Where `2026-10-21` goes when fetching an increase request**

The date-shaped string `2026-10-21` appears in the Claude API's example call for retrieving a spend limit increase request through `GET /v1/organizations/spend_limit_increase_requests/{spend_limit_increase_request_id}`. It travels as an HTTP header value, written in curl with the `-H` flag:

```bash
-H 'anthropic-version: 2026-10-21'
```

Get Spend Limit Increase Request does not require this header: it is listed as an optional string under the name `anthropic-version`.